**Q: In my experience a review tool either catches lots of bugs or stays accurate, never both. Which kind is Claude Opus 5?**

Claude Opus 5 does well on both measures. Its recall is high, meaning it finds real bugs at a high rate per pass. Its precision is high too: the additional findings it raises are mostly real issues rather than false positives.

That accuracy holds at lower settings of effort, the parameter that controls how much the model thinks. You can therefore run a fast pass at review time and follow it with a more thorough pass later. Watch your wording, though. A prompt that says "be conservative" or "only report high-severity issues" might be taken literally and reduce what gets reported, so ask for everything and filter separately.